**Q: To attach a file with Claude's browser toolset in the Messages API, I assume I can point `file_upload` at the pixel coordinates of the upload button, the same way clicks work. Correct?**

That assumption is mistaken. Clicks accept a coordinate or an element reference, but the `target` of `file_upload` must be an element reference, a `BrowserRefTarget`. Such a reference, for example `"ref_7"`, comes from a prior `read_page` or `find` result.

The action sets the value of a file-input element to one or more files. You name those files in `paths` or `document_ids`. Each field is optional by itself, but at least one of the two is required.

```json
{
  "target": {"type": "ref", "ref": "ref_7"},
  "paths": ["report.pdf"]
}
```

An optional `tab_id` completes the `BrowserFileUploadInput` type.